To get sheet-music notes from a publisher's site to the Claude API, a choir-management app downloads each file, writes it to a temp folder, reopens it, uploads it and then cleans up. Leftover temp files keep piling up.

The disk step can go. In the Anthropic TypeScript SDK, `client.files.upload()` accepts a `Response` from the built-in `fetch` directly. It also accepts a web `File` instance, which suits notes that the app writes itself:

```typescript
await client.files.upload({
  file: await fetch("https://somesite/file")
});

await client.files.upload({
  file: new File(["my bytes"], "file.txt", { type: "text/plain" })
});
```

For a `Response` or a `File` passed this way, the SDK sends the content type that the object already has. The downloaded file keeps the type on its response, and the `File` goes up as `text/plain` because that is its `type`. An upload with no type is sent as `application/octet-stream`.